A grant writer named Osei has just copied his claude.ai history into Claude Desktop on third-party (3P), where replies come from his organization's own inference provider. His funding-applications project used to come with a house style for every draft, and now Claude isn't following it. He is about to retype the rules at the top of each message.

Retyping is unnecessary, because the claude.ai import brought the project's custom instructions along and is waiting for his approval. Claude Desktop shows an imported project's custom instructions on the project's page, and they take effect only after the user reviews and accepts them.

Osei finds imported projects on the **Projects** page and imported chats in the sidebar. He opens the project's page, using the **Folders and tasks** link under the card if there is one and the card itself otherwise, then reads the instructions and accepts them.